# True or false: leaks on research preview MCP tunnels

Each statement concerns a research preview MCP tunnel in claude.ai after one of its credentials leaks. Decide before reading the answer.

**1. "Two tunnels with a Beta badge get the same response."**
False. The badge settles nothing about which steps to follow. The banner or token displayed on each tunnel's page determines them.

**2. "A page can show neither a banner nor a Beta token."**
True. An organization that lacks access to MCP tunnels sees a **Tunnel token** there instead.

**3. "Every Tunnel token leak ends in the 'This is a beta tunnel' steps."**
False. Those steps apply when the token's value can be shown. A **Tunnel token** that can only be rotated is treated with the **Beta token** steps.

**4. "On a 'This is a beta tunnel' tunnel, the Owner archives first and tidies up later."**
False. The Owner starts on the **Tunnels** page, using **Manage keys** under **Tunnels API** to revoke each active Tunnels API key. Next comes **Organization settings > Connectors**, where every custom connector pointing at the tunnel domain is removed. The archive follows, and it is permanent.

**5. "A possibly exposed host needs nothing beyond the archive steps."**
False. A host, a cluster, or a private key that could be exposed each triggers the compromised MCP tunnel response.

**6. "If a cluster and an Owner's account could both be exposed, the compromise response covers both."**
True. Securing the account and checking each tunnel is the separate case for when no private key, cluster, or host is at risk.